Grace looks after build machines that were set up at different times, so some run Claude Code v2.1.200 and others run v2.1.320. She set `CLAUDE_CODE_DISABLE_FEATURE_FLAGS` to `1` everywhere to turn off feature-flag fetching, yet only the newer machines responded.

The older machines do not know that name. `CLAUDE_CODE_DISABLE_FEATURE_FLAGS` requires Claude Code v2.1.319 or later. Its older name is `DISABLE_GROWTHBOOK`, which is the only one that v2.1.124 through v2.1.318 read. The older name still works, so it covers both groups of Grace's machines:

```bash
export DISABLE_GROWTHBOOK="1"
claude
```

With feature-flag fetching turned off, Remote Control and the other features that need it are unavailable, and telemetry event logging stays on unless `DISABLE_TELEMETRY` is also set.